Pagination cursors in the Claude Enterprise Spend Limits API, returned as `next_page` and sent back as `page`, are bound to the filters that issued them. Query parameters therefore must not change in the middle of a sequence. Changing `user_ids[]`, `period[]`, `status[]` or `actor_ids[]` while passing an old cursor returns a 400 with the message "cursor does not match current query parameters". To apply different filters, start a new sequence from the first page.